**Reference card: `agent_with_overrides` compared with `sessions.update()` in Claude Managed Agents**

A session normally takes its configuration from an agent, the stored and versioned definition of model, system prompt, tools, MCP servers and skills. Two mechanisms let a single session differ from that definition.

| | `agent_with_overrides` | `sessions.update()` |
|---|---|---|
| When it is used | At session creation | On an existing session whose status is `idle` |
| Agent fields covered | `model`, `system`, `tools`, `mcp_servers`, `skills` | `agent.tools` and `agent.mcp_servers` only |
| How values apply | A value replaces the agent's value in full | Arrays replace the session's arrays in full |
| New agent version | None | None |
| Agent object modified | No | No |

**Fields available only at creation.** A session that needs its own `model`, `system` or `skills` must receive them through `agent_with_overrides`. After creation, the model configuration (the `inference_geo` pin included) and the configured `system` field hold for the session's whole lifetime.

**Permission policies.** These are part of `agent.tools`, so they can be changed later by passing a complete replacement array to `sessions.update()` on an `idle` session. The new policy belongs to that session and does not propagate to the agent, whose stored policy stays as it was. The array should retain the toolset's `default_config` and `configs` and each custom tool's `permission_policy`. Omitting them resets the policy to `always_allow` and re-enables the web tools.

**Fields outside the table.** `title`, `metadata` and `budget` describe the session and have separate session-update paths.